**How repository skills reach a Claude Managed Agents agent**

A skill is a directory whose `SKILL.md` file carries a name, a description and instructions for a task. In Claude Managed Agents (beta `managed-agents-2026-04-01`), a session that mounts a GitHub repository on an Anthropic-hosted environment (`anthropic_cloud`) gets the skills in that repository's root `.claude/skills/` directory automatically. Self-hosted sandboxes do not clone GitHub repositories, so the feature does not apply to them.

Discovery happens when the session starts. Each skill's name, description and sandbox path go into the agent's system prompt. An agent on `claude-sonnet-5-5` with the public `anthropics/claude-cookbooks` repository mounted can therefore name `cookbook-audit` and the path of its `SKILL.md` when asked what skills it has, and it needs no file exploration to do so.

The description is the routing key. The model matches the intent of a request against it, so the user never has to name the skill. Asking that same agent for a notebook audit against the cookbook style guide triggers `cookbook-audit`, although the request contains neither "skill" nor "cookbook-audit".

Once triggered, the agent reads first and then follows. The first call to the built-in `read` tool in the turn opens `SKILL.md`. The agent then does what the file says, which here means reading `style_guide.md`, running `validate_notebook.py` and scoring against the rubric, instead of making up an audit process of its own.

The scan is a single event, and its result is persisted for the life of the session. A skill pushed to the repository while the session runs has no effect on that session. It is picked up by the next session created against the repository.